**The Agent SDK section of the Claude Code docs**

The Agent SDK section is a dedicated part of the Claude Code docs, and it holds the documentation for the Claude Agent SDK. It came out of a reorganization that accompanied the rename from the Claude Code SDK. The material remains inside the Claude Code docs, where it was before, and the change is that the SDK now has an area of its own there.